The operations lead at a logistics firm wants her AI assistant to work with company software, but some of that software is a popular commercial tool and some is an application her developers wrote themselves. Anthropic's article on the Model Context Protocol (MCP), dated October 31, 2025, describes two paths, chosen by need. The first is Connectors in Claude: pre-built MCP servers that she adds by opening Claude, browsing what's available and clicking. The second is building custom MCP connections, which anyone may do because MCP is open-source. MCP is the open standard that defines how LLMs communicate with external systems. For a mainstream tool covered by the connector library, she takes the first path; for the in-house application, where no MCP server exists yet, her developers take the second and follow the Model Context Protocol documentation.